**Claude keeps launching heavy builds on my small Linux VM. Can Claude Code tell it when RAM is running low?**

Yes, on Linux and WSL, with Claude Code v2.1.304 or later. Set `CLAUDE_CODE_WARN_MEMORY_FREE_GIB` to a whole number of GiB. When available memory falls below that amount, Claude Code sends Claude a system reminder saying how much is available.

```bash
export CLAUDE_CODE_WARN_MEMORY_FREE_GIB=4
claude
```

The reminder is off if the variable is unset, `0`, or anything other than plain digits, so `4G` or `3.5` gives you no warning. It also has to be set in the environment that launches Claude Code. A copy delivered through the `env` block of a settings file is ignored.